Before a Flutter app registers any listeners or joins a Zoom Video SDK session, it should initialize the SDK. That is the opening step of the six-step workflow that the partner-built Zoom plugin recommends; the plugin lives in the knowledge-work-plugins repository that Anthropic hosts on GitHub. The settings object for this step is an `InitConfig`, and the app passes it to the `initSdk` call:

```text
initSdk(initConfig)
```